Suppose Claude has requested a weather lookup through the Messages API with a `tool_use` block whose `id` is `toolu_abc123`, and the application has obtained the answer "72°F and sunny". Delivering that answer means sending a `user` message with an array as its content. The output goes in the block's `content` field, and the call's identifier is copied into `tool_use_id`. This block's type is `tool_result`:

```json
{"role": "user", "content": [{"type": "tool_result", "tool_use_id": "toolu_abc123", "content": "72°F and sunny"}]}
```